**No `OK` from openssl after issuing a tunnel cert from our replacement CA. Now what?**

Leave everything unrevoked. On a Claude Enterprise MCP tunnel using a certificate authority (CA) and key you supplied, correct any setup error and repeat the issuing step. As you repeat it, keep the original old Secret name in your records unchanged. Then rerun the check from the directory holding the new `ca.crt`. The Helm version restarts the deployment once the check passes:

```bash
kubectl -n mcp-tunnel get secret mcp-tunnel -o jsonpath='{.data.tls\.crt}' | base64 -d |
  openssl verify -no-CApath -no-CAstore -CAfile ca.crt &&
  kubectl -n mcp-tunnel rollout restart deployment/mcp-tunnel &&
  kubectl -n mcp-tunnel rollout status deployment/mcp-tunnel
```

Do this in each cluster, and wait until `kubectl -n mcp-tunnel get pods -l app.kubernetes.io/component=gateway` lists no old pod. On Docker Compose, pipe the deployment's `data/tls.crt` into the same `openssl verify` command.